**Matching a PHI question to the right reference**

Questions about sending protected health information (PHI) through a Claude API feature have different homes, in addition to the signed Business Associate Agreement (BAA). Does the feature limit where PHI may be placed, as structured outputs do by barring it from JSON schema definitions? The PHI handling guidelines answer that. Is the feature eligible for HIPAA readiness? The feature eligibility table shows this for each feature it lists. What is covered, and what configuration and compliance requirements apply in detail? That is the HIPAA Implementation Guide, at `trust.anthropic.com/resources`.